Audience segments and subscription topics are two kinds of object on the Resend email platform, and an AI agent can manage both. Each can be created, listed, retrieved and removed. Updating is additionally listed for topics, while the operations named for segments stop at those four. Both sets of operations are provided by the Resend connector, available in the Claude marketplace.